If Claude asks for a harmless search and a prohibited action in the same response, an Inference hooks AI security server (Claude Enterprise only) must either allow both or deny both. Calls made from code that Claude runs in the code execution tool don't join that group: they're presented on their own, ahead of running. In each case the request listing the calls, decided by one verdict, is a tool call frame.